Teammates do not always remember to tag Claude, and for certain kinds of messages in a Slack channel they may not need to. A user can name the types of messages Claude should pick up, and Claude is then able to answer those even though no tag is present. Answering named kinds of untagged messages is a capability of Claude Tag, Claude's membership in a team's Slack workspace.